A campsite booking system shows an "expires" column for the site maps and event flyers that it uploads for Claude. Its older Java code still attaches a header from the beta period, and the expiry value comes back for some files and is missing for others.

The header explains it. On the Claude Files API, requests that send `files-api-2025-04-14`, the old beta header, get the expiry value back only when an expiry is set. The API is now out of beta, so code using the Claude Java SDK should call `client.files()` with no beta header and read `expiresAt()`:

```java
FileMetadata flyer = client.files().upload(
    FileUploadParams.builder()
        .file(Paths.get("/path/to/doc.pdf"))
        .expiresInSeconds(86400L)
        .build());
System.out.println(flyer.expiresAt()); // an Optional
```

`expiresAt()` is an `Optional`, empty for a file with no expiry. Dropping the header needs SDK 2.56.0 or later. Expiry isn't a guaranteed-deletion control.